**My host connects to several MCP servers, and I've been keying my skill registry by skill name. Two servers both offer `code-review`. Did one of them break the spec?**

Neither did, and the registry key is what needs to change. In the Model Context Protocol (MCP) Skills extension, names are only labels and are not guaranteed to be unique. A skill's identity consists of the originating server's identity plus the skill URI.

The URI alone isn't sufficient either, since identity includes the server: `skill://code-review/SKILL.md` from one server is a different skill from the same URI on another. Hosts MUST preserve both server identity and URI in registries, approvals, and caches, so key all three on that pair.